Each job in onboarding an M5Stack board has its own file. Finding the port and chip is done by `detect.py`, downloading through the M5Burner API by `fetch_firmware.py`, wrapping esptool by `flash.py`, and uploading apps by `install_apps.py`. Checks of I2C, LCD, speaker and buttons run in `smoke_test.py`, while paste mode, hard reset and boot-log capture are shared through `mpy_repl.py`. `onboard.py` orchestrates the run. Fingerprint-to-model-to-firmware lookups are in `references/hardware_signatures.md`, and NVS key types and failure modes in `references/uiflow2_nvs.md`. Together these make up the m5-onboard skill of Anthropic's cwc-makers plugin.